**SSH upload of the remote server and engine (Claude Desktop on 3P, offline installer)**

The remote server is about 3 MB and the Claude Code engine is about 100 MB. These are the two programs that Claude Desktop puts on the host of an SSH remote session. When Claude Desktop on third-party (3P) was installed with the offline installer, it uploads both to a Linux host over the SSH connection. The upload isn't once per machine: expect it for each user account on the host and for each Claude Desktop version.